Supported models for Claude for Foundation Models, the Swift package that is in beta on the Claude API and brings Claude to Apple's Foundation Models framework, group by family as follows.

- Fable: `claude-fable-5-2`, `claude-fable-5-1`, `claude-fable-5`
- Mythos: `claude-mythos-5-2`, `claude-mythos-5-1`, `claude-mythos-5`, `claude-mythos-preview`
- Opus: `claude-opus-5-6`, `claude-opus-5-5`, `claude-opus-5`, `claude-opus-4-8`, `claude-opus-4-7`, `claude-opus-4-6`, `claude-opus-4-5-20251101`
- Sonnet: `claude-sonnet-5-6`, `claude-sonnet-5-5`, `claude-sonnet-5`, `claude-sonnet-4-6`
- Haiku: `claude-haiku-5-5`, `claude-haiku-4-5-20251001`

An app that will ship with App Attest should have models and data retention checked before one of these is chosen.